Site reliability engineer Jonas follows slow requests across services with OpenTelemetry, but the trail goes cold at MCP tool calls. He wants to pass trace data along and assumes the keys need a vendor prefix.

They do not. As an exception to the prefix requirement for `_meta` metadata keys, the Model Context Protocol (MCP) specification 2026-07-28 reserves `traceparent`, `tracestate` and `baggage` for OpenTelemetry trace context propagation. When present, their values must follow the W3C Trace Context format (`traceparent`, `tracestate`) and the W3C Baggage format (`baggage`). The exception keeps compatibility with existing implementations and with the OpenTelemetry semantic conventions for MCP.

Jonas adds the bare key next to the required request fields:

```json
"_meta": {
  "io.modelcontextprotocol/protocolVersion": "2026-07-28",
  "io.modelcontextprotocol/clientCapabilities": {},
  "traceparent": "00-0af7651916cd43dd8448eb211c80319c-00f067aa0ba902b7-01"
}
```